A scheduled or recurring job isn't the only thing to think about when a run sits waiting in a Slack channel with no notice from Claude; check how the routine was made. In Claude Tag, when a channel rule matching that channel's name sets a self-hosted environment, routines that Claude created in Slack can't open new sessions on it. Routines made any other way use the rule's environment unless they specify their own. Reviewing matching channels ahead of time shows whether any hold routines Claude created in Slack.